**Walkthrough: the three phases of the `interrupt.ts` example for Claude Managed Agents**

`interrupt.ts` is a TypeScript reference example that stops a Claude Managed Agents session while it is working. It proceeds in three phases: trigger, drain and verify.

*Trigger.* The example watches the session's event stream and acts the moment `span.model_request_start` appears. An interrupt is a normal client event, so it travels through the same call as any other event that the client sends:

```ts
await client.beta.sessions.events.send(session.id, {
  events: [{ type: 'user.interrupt' }],
})
```

When this call returns, the session may well still be active. It keeps running until it reaches a safe boundary, and then it goes idle. One case behaves differently: a `user.interrupt` sent while the session is paused at its budget is accepted and ignored, and it never appears on the stream.

*Drain.* Draining means reading the stream until the session is truly done. Here `stream` is the result of `client.beta.sessions.events.stream(session.id)`:

```ts
for await (const event of stream) {
  if (event.type === 'session.status_terminated') break
  if (
    event.type === 'session.status_idle' &&
    event.stop_reason.type !== 'requires_action'
  ) break
}
```

Two events end the loop. One is `session.status_terminated`. The other is `session.status_idle` with any `stop_reason.type` other than `'requires_action'`. An idle event whose reason is `requires_action` signals that the agent is waiting on a client-side event, such as a tool confirmation or a custom tool result, so the loop continues past it.

*Verify.* Once the stream has been drained to idle, the example checks the outcome by calling `sessions.retrieve()`.